**`user_profile_already_linked`: outside RFC 6749**

`user_profile_already_linked` is the single Claude Platform OAuth (beta) redirect error that standard OAuth 2.0 doesn't define. It appears when the customer's organization already has a link to your app through a different user profile, or when the user profile already has one through a different organization. The token endpoint can return it too, if either the profile or the organization was linked another way after the approval but before the code exchange.